**Filling in the entry for provider-backed sign-in**

Arjun copied an existing connector entry as a template for a new sales tool, tenant field included, and switched on sign-in through the company's identity provider. Claude Desktop didn't load the new entry.

**Auto-connect with your identity provider** (`oauth.enterpriseManaged`, Claude Desktop 20.10192.0 or later) has its own field requirements for a managed MCP server set to **Bring your own client**. First, register an OAuth client at the connector's service. Then set up the server's entry:

- **Client ID**: from that registration
- **Authorization server**: a single entry
- **Scope**: at least one scope of the service's API
- **Tenant ID**: left empty

Claude Desktop doesn't load an entry that misses one of these, so Arjun clears **Tenant ID** and checks the rest. The switch also depends on his identity provider and the server's authorization server both supporting MCP's Enterprise-Managed Authorization.